**Q: What sort of work actually needs a 300,000-token answer from Claude? I can't picture a use for it.**

Extended output, the Message Batches API beta that lifts `max_tokens` from 128,000 to 300,000, is intended for long responses produced in a single turn. Typical jobs are a book-length draft, technical documentation, exhaustive data extraction, a large code scaffold, or a long chain of reasoning. A complete guide to building distributed systems, written as one response, is a good example.

You turn it on with the `output-300k-2026-03-24` beta header. It is limited to the Message Batches API and to models with a batches ceiling in the output limits table. Claude Opus 5.6 and Claude Sonnet 5.6 fail on requests above 128,000 output tokens, header or not.